**My MCP server's skill says "pick a template from `templates/`". Can't the agent just call `resources/list` to see what's in that folder?**

Not reliably. `resources/list` enumerates the server's whole resource space, and it cannot be scoped to one subtree. Servers whose catalogs are large, generated or unenumerable may not implement a meaningful global listing at all.

SEP-2640, the MCP Skills Extension (status Final, created 2026-04-23), covers this case with an optional method, `resources/directory/read`. A skill is a directory of files, minimally a `SKILL.md`, that gives an agent workflow instructions, and those instructions often point at a folder such as `templates/` or `scripts/`. The method takes that folder's URI and returns its direct children. Clients may call it only on servers that declare `directoryRead: true`.